**Q: Market multiples moved since Claude built my comps sheet. I re-key them by hand, I suppose?**

Manual updates aren't needed once S&P Capital IQ or Daloopa is connected to Claude. With either of those connections in place, Claude can refresh the comparable company multiples for you. A short instruction is enough:

```
Pull latest healthcare SaaS comps and update the valuation sheet.
```

Swap in your own sector if the deal isn't in healthcare SaaS. Asking Claude for a refresh this way keeps your benchmarking current as public market multiples shift.